A JavaScript developer on macOS runs a script under a network-only sandbox. Its web requests fail even to an allowed host, and he also wants to keep his terminal multiplexer working inside.

Under `default: "allow"` (macOS only), Anthropic Sandbox Runtime (srt) sets `NODE_USE_ENV_PROXY=1` so that Node's `fetch` uses srt's proxy. That needs Node 22.21 or later, or 24.5 or later. An older Node's `fetch` ignores the proxy and fails, so his first step is to check which version of Node he runs and upgrade if it is older.

For the multiplexer, srt gives commands a `TMPDIR` of their own under `/private/tmp`. They may create Unix sockets there, and `tmux` starts a server there, even though Unix sockets are among the channels that this mode otherwise restricts.